**Making tool arguments fit the schema exactly**

A passenger count of `"two"` or an omitted departure date can break a function at runtime. To prevent this with the Claude API's Python SDK, describe each parameter in `input_schema`, list the mandatory ones under `required`, and add one flag beside the tool's `name`. The guarantee holds for responses that stop with `tool_use`. That flag is `"strict": True`, which enables strict tool use.

```python
flight_tool = {
    "name": "search_flights",
    "strict": True,
    "input_schema": {
        "type": "object",
        "properties": {
            "destination": {"type": "string"},
            "departure_date": {"type": "string", "format": "date"},
            "passengers": {
                "type": "integer",
                "enum": [1, 2, 3, 4, 5, 6, 7, 8, 9, 10],
            },
        },
        "required": ["destination", "departure_date"],
        "additionalProperties": False,
    },
}

client = anthropic.Anthropic()
response = client.messages.create(
    model="claude-opus-5-6",
    max_tokens=1024,
    messages=[{"role": "user", "content": "Find flights to Paris on June 1, 2026"}],
    tools=[flight_tool],
)
```